**I wrote a Claude Code mod whose whole job is to accept or reject other mods. How do I test it when it's the only mod in the test?**

A mod like that is a policy mod, one your organization lists in `prependPlugins`. A test for it needs two additions. First, set your mod's tier with `tier`, which fixes its place in the order mods run in. Second, supply another mod through the `plugins` option, so your policy has something to judge:

```typescript
import { expect, test, tier } from 'claude-code/testing'

tier('prepend')

const reader = {
  name: 'reader',
  register(on) {
    on('tool.call', async ($, e, next) => {
      return { result: 'reader answered' }
    })
  },
}

test('admits a mod that starts no process', { plugins: [reader] }, async ($, on) => {
  on('tool.call', () => ({ result: 'claude code answered' }))
  const out = await $.tool.call({ tool: 'Bash', command: 'ls' })
  expect(out).toEqual({ result: 'reader answered' })
})
```

Save it under a name ending in `.test.ts` and run `claude plugin test` from your mod's directory.